# Code review: SCIM attributes for Claude smart report filters

**Context.** Our Claude Enterprise organization wants smart reports (analyses of how a team uses Claude and what it costs) scoped to finance, sales, and engineering. Our identity provider groups don't map to those functional teams, so this change pushes department and cost center through SCIM, the user provisioning sync, to filter on them instead.

**Submitted PATCH body:**

```
{
  "schemas": ["urn:ietf:params:scim:api:messages:2.0:PatchOp"],
  "Operations": [
    { "op": "replace", "path": "urn:ietf:params:scim:schemas:extension:enterprise:2.0:User:department", "value": "D-410" }
  ]
}
```

**Comment 1: structure is right.** User creation and updates keep the structure we already use, with the new attributes added. The department path correctly uses the SCIM enterprise extension.

**Comment 2: the department value will confuse people.** Whatever we send is what the report filter displays, so an admin would see "D-410." Send a name such as "Finance" unless we actually want the code shown.

**Comment 3: cost center is missing.** We planned to filter on both attributes. Add a second operation on `urn:ietf:params:scim:schemas:extension:enterprise:2.0:User:costCenter`. Our finance staff know cost centers by code, so a code is the intended display value there.

**Revised body:**

```
{
  "schemas": ["urn:ietf:params:scim:api:messages:2.0:PatchOp"],
  "Operations": [
    { "op": "replace", "path": "urn:ietf:params:scim:schemas:extension:enterprise:2.0:User:department", "value": "Finance" },
    { "op": "replace", "path": "urn:ietf:params:scim:schemas:extension:enterprise:2.0:User:costCenter", "value": "CC-1234" }
  ]
}
```

**Comment 4: check the identity provider first.** Most identity providers can map their department and cost center user attributes to these two paths in the SCIM app configuration, so confirm whether ours does.

**Verification.** Once values are flowing, start a new report in Analytics > Smart reports and confirm that "Finance" and "CC-1234" are listed as filter options.